**Which Skill Version `latest` points to**

When a reference to a Skill in the Claude API uses `latest`, it resolves to that Skill's newest Skill Version. To see the ID of that version, read `latest_version_id` on the `BetaSkill` object, which the beta endpoint `POST /v1/skills` (Create Skill) sends back. A Skill never has zero versions, so there is no case in which this field is left unset.